An emergency planner asks Claude for a flood-preparedness poster, steps away for coffee, and returns to find Claude asking her a question. She expected a finished poster and isn't sure what to do next.

This is a normal step in Design and Slides, the beta feature of Claude Desktop for Claude for Government that makes designs and slide decks. When Claude asks to create a design or deck, she confirms by clicking **Create**. Later she may request an edit, such as a larger hotline number. When Claude asks to save that change to the poster, she clicks **Update**. The poster opens beside her conversation, where she and Claude can both edit it.

Design and Slides require Claude Desktop 6.6395.0 or later, and her administrators must have turned them on.